Two switches control whether Team and Enterprise members who sign in to Claude with /login can use skills delivered by MCP servers, and an Owner has to turn on both. One is the existing Skills switch. The other sits in admin settings under Connectors and carries the name of the beta feature itself, which Anthropic announced on November 24, 2026 as Skills over MCP.